`ANTHROPIC_API_KEY`, `ANTHROPIC_AUTH_TOKEN`, `AWS_BEARER_TOKEN_BEDROCK`, `HTTPS_PROXY`, and `NPM_TOKEN` are examples of the environment variables that Claude Code reads as empty in a remote MCP server's `url` and `headers`. They represent three groups. The two `ANTHROPIC_` names are Claude Code's own credentials, `AWS_BEARER_TOKEN_BEDROCK` is a cloud provider credential, and the last two are other credentials that an environment carries. These five are samples of each group and not the full list. A variable outside the covered set, such as `API_KEY`, expands as written.